**Which event name should our security vendor watch for Inference hooks outages, and how noisy is it?**

Have them watch for `inference_hooks_circuit_breaker_tripped` in your Claude Enterprise organization's Activity Feed. It marks a trip of the circuit breaker, which stops enforcement after sustained failures attributable to your AI security server. Volume is low, because one activity is recorded per trip rather than one per affected request. Your team or vendor can alert on it from monitoring they already run, such as a SIEM that ingests the feed.

One prerequisite applies: the activity is recorded only if the Compliance API is enabled for your organization. Administrators are also notified of a trip in the claude.ai notification center.